**Am I right that StubHub compared several AI models before it settled on Claude?**

That's correct. StubHub ran A/B tests, meaning side-by-side comparisons, with multiple AI models and measured them on key metrics. Timothy Addison, Engineering Org Chief of Staff at StubHub, described the outcome in Anthropic's case study: "The decision to choose Claude was entirely data-driven. We tested multiple model providers side by side, and Claude consistently delivered the best results for case resolution rates and customer satisfaction scores." Those two measures, resolution rate and customer satisfaction, are the ones on which the case study says Claude consistently outperformed the other models in StubHub's testing.